The chat `id` is the key for idempotent processing in an incremental Compliance API export of Claude Enterprise chats sorted by `updated_at`. Idempotent processing means that handling the same chat twice leaves a correct result. It is needed because a previously exported chat reappears ahead of the saved cursor after three kinds of event: a new message, a move into or out of a project, or deletion in claude.ai. Edits of other kinds, a rename for instance, carry no guarantee of reappearance.